Noor administers the Claude Console organization for a retailer's data team. The marketing side's Claude Enterprise organization already has company login working, and she has been searching Console for a way to attach her organization to it.

The feature she needs is Merge Organizations, and it isn't in Console. It lets a Team or Enterprise organization invite other organizations to join its parent organization (the entity that stores single sign-on, or SSO, settings) and share SSO configuration. The option is available only on Claude (claude.ai), so Console organizations can't initiate a merge and must be invited. Noor should ask an Owner of the Enterprise organization to send the invitation. Once merged, her Console organization gains the Identity and access page in Organization settings, where she can configure SSO and provisioning settings.